Remote control is a way to connect a machine to Claude Science, and machines connected this way can use the package mirror an Owner saved if they don't have their own. When you connect, the terminal names the mirror and shows where to save your login. Packages may still come from public sites, for example if the machine's own mirror isn't reachable when Claude Science starts.